Automating the analysis of complex Japanese documents for financial, manufacturing and distribution clients is the use of Claude described in an Anthropic customer case study from the Asia Pacific region. The work runs on Claude in Amazon Bedrock, with AWS as partner. The company doing it is Nomura Research Institute, known as NRI, a consulting and IT solutions firm in Japan.